You have two equivalent ways to make a batched Claude API request land on your own organization's bill when your app uses Linked billing, the beta feature for charging usage to a customer's Claude organization. The first is to send no `billing_policy` field at all. The second is to state it explicitly by setting `bill_to` to `self`. Either way, the message batch request is billed to you as usual. Neither route is available if Anthropic has limited your organization to billing customers, because that limit rules out Message Batches.